Passengers using a ferry line's onboard trip helper lose Wi-Fi seconds after asking a question. The developer searches the partial stream for a token to resume with and finds nothing.

None was sent. In Resumable Messages, the Claude Platform beta enabled under the header `resumption-2026-10-08`, the resumption token comes only when a response finishes. A turn's first request that loses its connection therefore leaves nothing to resume from, and the app should apply the error recovery steps for streaming messages.

The case differs for a resuming request, one that already carries a token. If its response never arrives, the app sends it again with that same token, and the API bills the retry if it serves it.